**Q: I maintain CLAUDE.md files for several services. What separates a great one from an adequate one?**

The claude-md-improver skill, which audits these Claude Code context files as part of the CLAUDE.md Management plugin in Anthropic's claude-plugins-official repository, names four key principles. A great CLAUDE.md is concise and human-readable. Its commands are actionable and can be copy-pasted. It contains project-specific patterns, not generic advice. It also records non-obvious gotchas and warnings. The skill's rules for its own edits follow the same lines: Claude is told to propose additions such as commands discovered during analysis or configuration quirks, and to avoid restating what is obvious from the code.